**Memory store writes after a pause**

Memory store writes can continue after an agent on a self-hosted Claude Managed Agents server is paused. The worker's token can write for up to an hour, even when the agent's `status.type` is `paused`. The response has two parts: do all the steps to stop the sandbox, and audit memory changes to see what was written.